**The Sentry `keys` endpoint**

`/api/0/projects/{org}/{project}/keys/` holds a Sentry project's client keys, also called DSNs, and supports GET and POST. Every key has `dsn.public`, `dsn.secret` and `rateLimit`. An individual key is addressed at `keys/{key_id}/`, where PUT updates it with an `isActive` boolean and a `rateLimit` object of `count` and `window`. The sentry-api skill in Anthropic's claude-tag-plugins repository documents both paths.

```
PUT /api/0/projects/{org}/{project}/keys/{key_id}/
{"isActive":bool,"rateLimit":{"count","window"}}
```